`CLAUDE_CODE_AUTO_COMPACT_WINDOW` and `CLAUDE_CODE_MAX_OUTPUT_TOKENS` are the two Claude Code variables for preventing context or token limit `400` errors from an LLM gateway that enforces a smaller context than the model's native window. Set the first to the gateway's limit, noting that its minimum value is 100,000 tokens. Set the second below the output limit of the gateway's model. The errors they prevent appear in the gateway's own words, such as `prompt token count of N exceeds the limit of M`.